"No silent supplement" is a rule in the `/demand-received` skill of the litigation-legal plugin in Anthropic's claude-for-legal repository. It applies when an inbound demand cites rules, cases or statutes that need verification and a query to the configured legal research tool (Westlaw, CourtListener, Trellis, Descrybe or a firm platform) returns few or no results for an authority. Claude is told to report what was found and stop, and not to fill the gap from web search or model knowledge without asking. The skill's reasoning is that a lawyer, not the skill, decides whether to accept lower-confidence sources.